`api.wif.federationRuleId` and `api.wif.organizationId` are the `values.yaml` keys that the MCP tunnel Helm chart (Claude Platform, research preview) needs for programmatic access, where the setup component authenticates through Workload Identity Federation. The first takes the federation rule ID, which begins with `fdrl_`, and the second takes the organization ID, a UUID.

```yaml
api:
  wif:
    federationRuleId: "fdrl_..."
    organizationId: "00000000-0000-0000-0000-000000000000"
```